# How to start a V2 session with the Claude Agent SDK in TypeScript

This walkthrough opens a session with the V2 Session API of the Claude Agent SDK, sends one message and reads the response. The function that creates the session is `unstable_v2_createSession`.

**1. Create the session.** Pass an options object that names the model. Declare the variable with `await using`, because a session declared that way closes automatically.

**2. Send input.** Call `session.send()` with your text and await it.

**3. Read the output.** Loop over `session.stream()` with `for await` and handle each message inside the loop body.

Together the three steps look like this:

```typescript
await using session = unstable_v2_createSession({ model: 'sonnet' });
await session.send('Hello!');
for await (const msg of session.stream()) { /* ... */ }
```

The `{ model: 'sonnet' }` object in the first line is the place where the model is chosen. The other two V2 functions, `unstable_v2_resumeSession` and `unstable_v2_prompt`, accept the same kind of object as their second argument.

**4. Compare with a working example.** The `hello-world-v2` example in the anthropics/claude-agent-sdk-demos repository has a basic session you can run. Install its dependencies first, then pick the `basic` mode:

```bash
npm install
npx tsx v2-examples.ts basic
```

The same script accepts three more modes. Use `multi-turn` to see a conversation with several turns, `one-shot` to see `unstable_v2_prompt()`, and `resume` to see session persistence.